**Update prompts on a shared Mac**

Dispatchers on three shifts share one Mac, and none of them is an administrator. Their technician redeployed the Claude Desktop `.pkg`, yet some of them still get the macOS request for an administrator's credentials before an update. On a Mac that several people use, the `.pkg` doesn't stop that message for everyone.

The remedy in Claude for Government is to turn automatic updates off for these people. The technician adds this key to the Mac's configuration profile:

```xml
<key>disableAutoUpdates</key>
<string>true</string>
```

A tenant administrator then turns on and locks **Block automatic updates** for a directory group that includes the dispatchers. Before choosing the group, they should check how settings apply when someone belongs to more than one group.

From then on, the agency must deploy each new version itself to every Mac and Windows computer that the group's members use.